**A clause-by-clause check of an inbound NDA**

A legal team may want every position in its playbook matched to quoted contract text, with a section number, a finding on whether the position is met, and a risk rating. It may also want the full NDA read, schedules too, from the receiving party's side. Those steps can be saved in Claude as a skill, a stored workflow, and the Claude for legal tutorial's example of one is `/nda-first-review`.